A loop that reads `$entry->id` from every resource attached to a Claude Managed Agents session makes an assumption that one resource type breaks, since that type carries no ID. The remedy is a type check placed ahead of the ID access. When walking the `data` returned by the beta `list` method on `$client->beta->sessions->resources` in the Claude PHP SDK, the type to pass over is `memory_store`.

```php
$typesByID = [];
foreach ($client->beta->sessions->resources->list($session->id)->data as $entry) {
    if ($entry->type === 'memory_store') {
        continue;
    }
    $typesByID[$entry->id] = $entry->type;
}
```